**From contract review to music composition**

Flagging risky clauses in an agreement, calculating team velocity for a sprint, updating CRM opportunities, structuring SEO content for search intent, composing original tracks, and assembling monthly reports can each be taught to Claude as a reusable playbook. One playbook can even evaluate another and propose improvements. Whether recording an organization's practices, supplying expertise a person lacks, or combining for complex workflows, these playbooks are Claude skills.